**Q: New to this. I put my gateway key into `ANTHROPIC_CUSTOM_HEADERS` and enabled discovery, but our gateway never logs a `/v1/models` call from Claude Code. How can I tell what's happening?**

Start a session with `claude --debug` and search the debug log for this line:

```
[gatewayDiscovery] skipped
```

Claude Code writes it when it skips gateway model discovery, the startup lookup that adds gateway models to the `/model` picker, because neither the `Authorization` value nor the `x-api-key` value resolved. A credential that lives only in `ANTHROPIC_CUSTOM_HEADERS` doesn't count, so your setup is skipped too. Supply the credential in a way that resolves one of those headers, such as `ANTHROPIC_AUTH_TOKEN`, `ANTHROPIC_API_KEY`, or an `apiKeyHelper`.